Restating background is unnecessary when it already exists in a Slack thread, a channel or a connected tool. A link plus a one-sentence outcome is enough, as in this request:

```text
@Claude take over the bug in the thread linked above. Fix it and open a draft PR.
```

Such a short message works because of what Claude Tag can reach. Claude reads the thread where it was tagged, is able to search public channels in the workspace, and uses the channel's connections (admin-linked tools such as GitHub or Drive).